# Code review: a request body for a deploy pipeline's federation rule

A teammate proposed this body for the Claude API endpoint `POST /v1/organizations/federation_rules`. The rule should mint Anthropic access tokens only for pushes to the main branch of one repository. The draft has three problems.

```json
{
  "issuer_id": "fdrl_01SDCCSbTxrXDpWc1phhtcfK",
  "match": {
    "claims": {
      "event_name": "push",
      "ref": "refs/heads/main",
      "repository_id": 123456789,
      "repository_owner_id": 987654321
    }
  },
  "name": "prod-deploy-pipeline",
  "oauth_scope": "workspace:developer",
  "target": "svac_01SDCCSbTxrXDpWc1phhtcfK",
  "workspace_id": "wrkspc_01AbCdEfGhJkLmNpQrStUvWx"
}
```

**Comment 1: wrong kind of ID in `issuer_id`.** Tagged IDs start with a prefix that shows what they refer to. An issuer ID begins with `fdis_`, while `fdrl_` marks a federation rule. The other two IDs have the right prefixes: `svac_` for the service account and `wrkspc_` for the workspace. Use `"fdis_01SDCCSbTxrXDpWc1phhtcfK"`.

**Comment 2: quote the numeric-looking IDs.** The `claims` map holds strings and can match only string-valued claims, so write `"repository_id": "123456789"` and `"repository_owner_id": "987654321"`. A claim that is not a string needs `match.condition`, a CEL expression over `claims`.

**Comment 3: `target` is an object.** It names the service account that minted tokens act as, and it carries a type:

```json
"target": {
  "service_account_id": "svac_01SDCCSbTxrXDpWc1phhtcfK",
  "type": "service_account"
}
```

**Approved: the choice of claims.** Exact matches on `event_name: "push"` and `ref: "refs/heads/main"`, together with the repository and owner IDs, express the intended limit. Each pair is compared with a top-level claim of the verified JWT, and all populated matcher fields must pass for the rule to apply.